The Verification Portal affects staffing under Enterprise Frontier Safeguards (beta). A company that confirmed the program requirements when it accepted the terms must respond to Anthropic's alerts within 48 hours and report back within 7 days. If that company applied in the Verification Portal, its security contact also has to be reachable 24/7 for these alerts. Anthropic doesn't ask a company that didn't confirm the requirements for 24/7 coverage. Such a company has days, not hours, to respond and should send alerts to a queue that someone checks every working day.